**Identity provider sends no email address**

Claude for Government routes people to a tenant by their email domain, and sign-in fails if the identity provider's response carries no email address. The person then sees a page titled **Email address missing**. On the provider's side, the remedy is to add an attribute or claim that holds the email. The alternative for the tenant administrator is to name that attribute or claim in the **Attribute mapping** setting.